Clicking and typing on the screen is the third choice when Claude works on a task. Ahead of it is a browser, either Claude Desktop's built-in browser or Chrome via Claude in Chrome when the user prefers Chrome. Ahead of both is any available connector, with Slack, Microsoft 365, Google Drive, and Gmail as examples. This order of connectors, browser, then screen interaction is how Claude Cowork applies its rule of the most precise tool first. The final step relies on computer use, a beta on Pro, Max, and Ultra plans in Claude Desktop for macOS and Windows.